# Troubleshooting a vendor comparison made with Claude

**The spreadsheet looks bare in the chat.**
What appears in the conversation is a preview, and it shows basic structure only. Download the Excel file and open it. The file carries the proper formatting, color-coding for easy scanning, and in-cell notes that point out concerns.

**The downloaded file still looks like default output.**
Check whether the prompt set any design standard. Specific design language pushes Claude toward stronger execution than it delivers by default when it creates files such as spreadsheets. Claude Academy's example uses phrases such as "expert-grade execution" and "surgical precision and craft". Include cues of that kind in the request.

**The proposals are messy, and preparing them is delaying the start.**
Skip the preparation. Claude handles a variety of formats and types of data, so the documents can go into the chat without being organized or cleaned up.

**The proposals leave terms unclear or information missing.**
Treat those gaps as material for the vendor meetings. In a follow-up prompt, ask Claude to turn unclear terms, missing information, add-on costs and potential concerns into a prep document of questions. One wording is: "I'm meeting with each vendor this week. Based on what you found in the proposals, what questions should I ask? Focus on the unclear terms, the add-on costs, and anything that needs clarification before we commit." The questions help you negotiate better terms or clarify what matters before signing.